**How Anthropic Handles Vulnerability Reports for Claude Code Action**

Claude Code Action is a general-purpose Claude Code action for GitHub pull requests and issues that can answer questions and implement code changes. Its code lives in the GitHub repository anthropics/claude-code-action, which Anthropic maintains. The repository carries a security policy in a file named SECURITY.md, and that file explains where security findings about the action should go.

The policy opens by thanking readers for helping to keep the action, and the systems it interacts with, secure. It then states Anthropic's position in its own words: "The security of our systems and user data is Anthropic's top priority." Anthropic adds that it appreciates the work of security researchers who act in good faith when they identify and report potential vulnerabilities.

For the reporting channel, the policy names HackerOne, where Anthropic's security program is managed. Anthropic asks that any validated vulnerability in the action's functionality be reported through the HackerOne submission form, which SECURITY.md links at this address:

```
https://hackerone.com/4f1f16ba-10d3-4d09-9ecc-c721aad90f24/embedded_submissions/new
```

The wording differs between the two statements. Anthropic's appreciation extends to researchers who identify and report *potential* vulnerabilities, while the request to use the submission form refers to any *validated* vulnerability.